**How many tokens did that Claude call use?**

*Total newcomer here. I swapped the base URL in my OpenAI Python script to try Claude. Where do I look to see the size of my prompt and the reply?*

Look at the `usage` object on the response. Anthropic's OpenAI SDK compatibility layer fully supports `usage.prompt_tokens`, `usage.completion_tokens` and `usage.total_tokens` for Claude API calls. Using your existing `client`:

```python
response = client.chat.completions.create(
    model="claude-opus-5-6",
    messages=[{"role": "user", "content": "Who are you?"}],
)

print(response.usage.prompt_tokens)
print(response.usage.completion_tokens)
print(response.usage.total_tokens)
```

Those three counts are what you get. The finer-grained `usage.prompt_tokens_details` and `usage.completion_tokens_details` fields are always empty.